Server-side fallback is offered through the Messages API only, in beta and on select models. It retries a refused request on another model and is available on the Claude API and on Claude Models on Google Cloud (Anthropic managed). Managed Agents doesn't have it. A request needs one of two beta header values, `server-side-fallback-2026-07-01` or `server-side-fallback-2026-06-01`, which the Python SDK takes in `betas`:

```python
client = anthropic.Anthropic()

response = client.beta.messages.create(
    model="claude-opus-5-6",
    max_tokens=1024,
    fallbacks="default",
    messages=[{"role": "user", "content": "How do I prevent buffer overflows in C?"}],
    betas=["server-side-fallback-2026-07-01"],
)
```